The quote-build skill of Claude for Manufacturing presents a per-unit price at each quantity break and keeps the setup contribution visible within it. A quantity break is one of the order sizes being priced, and setup is the one-time cost of preparing the machine. With that contribution shown, the customer can see why 1,000 pieces are cheaper per piece than 100, and the estimator can defend the spread.